# Configuration audit: model IDs in services that use structured outputs

**Scope.** Four internal services rely on structured outputs, the Claude Platform feature that holds a response to a JSON schema supplied in the request. This audit compares each configured model ID with the IDs that support the feature.

| Service | Configured ID | Finding |
|---|---|---|
| Receipt reader | `claude-haiku-4-5-20251001` | Matches |
| Contract summaries | `claude-opus-4-7` | Matches |
| Ticket fields | `claude-sonnet-5-5` | Matches |
| Research notes | `claude-mythos-preview` | Matches |

**Date suffixes.** A reviewer asked why only the receipt reader's ID ends in a date. Among the supported IDs, exactly two are written that way: `claude-haiku-4-5-20251001` and `claude-opus-4-5-20251101`. The remaining IDs have no date, so the other three entries are correct as written.

**Alternatives within each family.** If a team changes models later, these IDs keep structured outputs available:

- The receipt reader has one other Haiku option, `claude-haiku-5-5`.
- The ticket service can choose among four Sonnet models in total: `claude-sonnet-4-6`, `claude-sonnet-5`, `claude-sonnet-5-5` and `claude-sonnet-5-6`.
- The contract service has seven Opus choices. In the 4.x line they are `claude-opus-4-5-20251101`, `claude-opus-4-6`, `claude-opus-4-7` and `claude-opus-4-8`. In the 5.x line they are `claude-opus-5`, `claude-opus-5-5` and `claude-opus-5-6`.
- The research service can leave the preview model for `claude-mythos-5`, `claude-mythos-5-1` or `claude-mythos-5-2`. Fable is supported at the same three versions, as `claude-fable-5`, `claude-fable-5-1` and `claude-fable-5-2`.

**Action.** No ID needs to change today. Teams should copy future IDs from the lists above character for character, including the date on Haiku 4.5 and Opus 4.5.